No cloud and no npm are the two absences that Ory Corp's code search plugin advertises in the Claude marketplace. The plugin is Lumen, and its listing calls the search local. A developer who wants Claude to search a codebase semantically without relying on either the cloud or npm is looking at what that listing claims Lumen provides.